**`await query_database(...)` in Claude's generated code**

`await query_database({'sql': '<sql>'})` shows how a tool appears inside the Python that Claude writes during programmatic tool calling on the Claude API. The tool is an async function that takes one dict of arguments and returns the text of the `tool_result` as a string. A supported model such as `claude-opus-5-6` awaits it, parses the string and prints only what it needs. Asked for the top 5 customers by revenue, it can write:

```python
import json

rows = json.loads(await query_database({'sql': '<sql>'}))
top_customers = sorted(rows, key=lambda x: x['revenue'], reverse=True)[:5]
print(f'Top 5 customers: {top_customers}')
```